After editing a Claude API environment, a data scientist named Ravi wants to confirm which libraries it lists and which hosts it allows. He has been keeping that information by hand in a spreadsheet.

The reply from the Claude API's beta Update Environment method, `POST /v1/environments/{environment_id}`, includes the environment's `config`. In an example response for a cloud environment, it reads:

```json
"config": {
  "networking": {
    "allow_mcp_servers": false,
    "allow_package_managers": true,
    "allowed_hosts": ["api.example.com"],
    "type": "limited"
  },
  "packages": {
    "apt": [],
    "cargo": [],
    "gem": [],
    "go": [],
    "npm": [],
    "pip": ["pandas", "numpy"],
    "type": "packages"
  },
  "type": "cloud"
}
```

The outer `type` is `"cloud"`. The `networking` object has type `"limited"` and holds `allowed_hosts`, `allow_mcp_servers` and `allow_package_managers`. The `packages` object has one list each for `apt`, `cargo`, `gem`, `go`, `npm` and `pip`, so Ravi finds his Python libraries under `pip`.